Effort, chosen per request on the Claude Platform, is a tradeoff between cost and intelligence, and it also affected elapsed time in Anthropic's tests. On DeepWideSearch, a 220-question benchmark that combines many-row collection with multi-hop retrieval, Claude Fable 5 spent 7.9 minutes per problem at its default effort. Set to `low`, the same model took 4.5 minutes per problem. Each configuration was run 3 times, and the timings describe Claude Fable 5 on this benchmark.